A systems accountant is about to push crypto entries into the company's main accounting system. Last month several entries failed to arrive, and he wants to catch problems both before and after this run.

The tres-report-analyzer skill, in the TRES Finance plugin for Claude Code, handles both TRES ERP reports, Pre-Sync and Post-Sync. For them it has Claude look at the configuration status breakdown, meaning how many items are ready versus misconfigured. It also covers missing account mappings, failed syncs and error patterns, and a debit/credit balance check.

He can upload the ERP Pre-Sync export, which has a `Chart of Accounts Summary` tab and `raw_data` with Configuration Status, and later the ERP Post-Sync export, a single `raw_data` tab of about 8 columns including Sync Status. Failed syncs are listed among the red flags at the top of the summary.